**Q: Where should I be standing, network-wise, when I debug `DNS lookup failed` or `upstream connection failed` from a Claude Enterprise MCP tunnel proxy?**

Inside the proxy's own pod (Helm) or container (Docker Compose). From there, verify the host and port configured for the route, confirm that DNS resolves the MCP server's name, and look for a firewall or network policy in the way. Helm installs have one more place to look: when the chart's egress policy is on, the server must be listed in the top-level value `networkPolicy.egress.mcpServers`. If that list is empty, add your other servers too, because the first entry ends the default rule allowing all pods in the release's namespace. Research preview tunnels need release 3.0.0 or later for these instructions.